**Products built on demand: a prediction from Block**

Software assembled on demand with AI to address a specific problem is where one Block leader expects the company's products increasingly to go. In his view, AI can add value by taking on a small business's unwanted back-of-house operations or by assisting Cash App customers with their finances, and delivering it to customers through Block's own products is the next phase. The forecast was made in an October 2026 Anthropic interview by Bradley Axen, Block's Head of AI Capabilities.